Anthropic's Streaming API supports streaming responses for a customer support chatbot built on Claude, and the front end completes the picture. The front end has to be set up to handle incoming chunks of text, the pieces in which a streamed reply is delivered. It then displays each chunk as it arrives, which simulates real-time typing in the customer's chat window.